**Microsoft Foundry in the Enterprise Admin Console**

Microsoft Foundry is one of the inference providers you can choose for Claude Desktop 3P in the Enterprise Admin Console. Its recommended **Credential kind** on the **Connection** page is **Interactive sign-in**. Fill in **Entra ID tenant ID** and **Entra ID client ID**. A third field, **Entra ID sign-in flow**, is optional.